Tomás, a backend developer at a staffing firm, has all the ingredients for turning questions into SQL with Claude: a schema, sample questions with their answers, and the user's request. He has been pasting them together in no particular order and wants a proven layout.

The Claude Cookbook guide "Text to SQL with Claude" (September 23, 2024) gives one in its Python function `generate_prompt_with_examples(schema, query)`. The order is role line, schema, example pairs, the user's question, then the output instruction:

```python
return f"""
You are an AI assistant that converts natural language queries into SQL.
Given the following SQL database schema:
<schema>
{schema}
</schema>
Here are some examples of natural language queries and their corresponding SQL:
<examples>
{examples}
</examples>
Now, convert the following natural language query into SQL:
<query>
{query}
</query>
Provide only the SQL query in your response, enclosed within <sql> tags.
"""
```

Here `examples` is a string of question/SQL pairs defined inside the function. Including such pairs is called few-shot prompting.